**`--safe-mode` and installed plugins in Claude Code**

`--safe-mode` is a flag for starting Claude Code. A session started with it loads no installed plugin at all, so the mods that come from those plugins (their hooks modules) don't run either, and nothing they add appears. To get your installed plugins back, start Claude Code again and leave the `--safe-mode` flag off the command.